**I want to show who's talking and warn people about a weak connection. What does Zoom's web Client View give me for that?**

Two of the four audio/video events in the Zoom Meeting SDK Web Client View fit. `onActiveSpeaker` delivers an array of `{userId, userName}` objects. `onNetworkQualityChange` delivers `{level, userId, type: 'uplink'}`, where `level` runs from 0 to 5: 0–1 is bad, 2 is normal and 3–5 is good. The other two events, `onAudioQos` and `onVideoQos`, carry audio QoS and video QoS data. All four use `ZoomMtg.inMeetingServiceListener`:

```javascript
ZoomMtg.inMeetingServiceListener('onNetworkQualityChange', (data) => {
  if (data.level <= 1) console.log('Network quality:', data);
});
```